The 400 message `block_binding: Extra inputs are not permitted` means that a Claude API request included `block_binding` inside `thinking` without the matching beta header. The fix depends on the platform. Where the controls beta is not offered, delete the field and fall back on stripping thinking blocks and retrying. Where the beta is available, keep the field and add the header value `thinking-binding-controls-2026-08-01`:

```
anthropic-beta: thinking-binding-controls-2026-08-01
```